Overnight, a newsroom's archive cleanup agent crashed. Its code assumed every shell request from Claude contained command text, and one request arrived without any.

The `bash_20250124` tool on the Claude API has two inputs to handle, `restart` and `command`. Anthropic's orchestration mode example checks both in Python before running anything:

```python
def handle_bash_block(block) -> tuple[str, bool]:
    if block.input.get("restart") is True:
        return "Shell restarted.", False
    command = block.input.get("command")
    if not isinstance(command, str) or not command:
        return "bash error: no command was provided.", True
    return run_bash(command)
```

`block` is the tool use block, and the returned pair is output plus an error flag. A restart is acknowledged without error. A missing, empty or non-string `command` yields an error result. Anything else goes to `run_bash`, which executes it locally with no sandbox.

Because the example uses a fresh subshell per call, a production agent needs a long-lived shell for `restart` to behave as documented.